# Annotated SKILL.md: bulk PDF form updates

Below is the body of a `SKILL.md`, the instruction file of an Agent Skill for Claude, followed by notes on its choices. All scripts named in it are written and bundled by the Skill's author.

````markdown
## Required packages
- pypdf
- pdf2image

## Workflow
1. Run `python scripts/analyze_form.py input.pdf > fields.json`
2. Convert the PDF to images and analyze each page:
   ```bash
   python scripts/pdf_to_images.py input.pdf
   ```
3. Write the planned updates to `changes.json`
4. Run `scripts/validate_form.py` to check `changes.json`
5. Apply the validated changes, then verify the result

See `scripts/analyze_form.py` for the extraction algorithm.
````

**Required packages.** Dependencies are listed in `SKILL.md`, and the author checks each one against the code execution tool documentation. The check matters on the Claude API, where nothing can be installed at runtime.

**Step 2.** A PDF can be rendered as images, so the Skill has Claude look at the pages. Its vision capabilities let it see field locations and types. The `pdf_to_images.py` converter has to come from the author.

**Steps 3 and 4.** When updating many fields, such as 50 drawn from a spreadsheet, Claude without validation might cite non-existent fields, set conflicting values, skip required fields or misapply updates. The intermediate `changes.json` is therefore validated before any change is made. This plan-validate-execute pattern fits here because the job is a batch operation. It also suits destructive changes, high-stakes operations and complex validation rules.

**The verbs.** `analyze_form.py` appears twice with different intent. "Run" in step 1 tells Claude to execute it, and "See" in the final line tells Claude to read it as reference.